**Our prompt team wants to ship clearer tool wording to conversations that are already running. Is that harmless if names and parameters stay the same?**

No. On models that run the Claude API's preserved-thinking prefix check, such as Claude Fable 5.1, a replayed `thinking` block is valid only if the conversation before it is unchanged, and the tools are part of that comparison. Each tool is compared as a full definition: name, description and `input_schema`. New wording in a single description therefore invalidates every thinking block minted before the edit. The API reports this as `prefix_binding_mismatch` with `pattern=tool_schema_changed`. Freeze each tool's text for the life of a conversation, and let the improved wording start with new conversations.